A script collects tool results from the traces of a hiking-trail conditions agent on Claude Managed Agents. It scans only what went into each turn, and its author notices that the collection is incomplete.

With OpenTelemetry tracing in the Full content mode, where spans include prompts and responses, tool results can be on either side of an `anthropic.session.turn` span. The input, `gen_ai.input.messages`, carries your messages and tool results, `system.message` events, and messages from other threads. The output, `gen_ai.output.messages`, carries the agent's messages, tool uses, and tool results.

The script should therefore read both attributes on every turn span. It also shouldn't assume that each input entry came from a hiker, because system events and other threads' messages are there too. In the default Metadata only mode, spans leave out prompts and responses.